`workflows.enabled`, set to `false`, prevents a first dynamic workflow run in self-hosted Claude Managed Agents. This matters for rollbacks, because releases 0.18.0 and earlier refuse the database once any agent has started a dynamic workflow run, including a run that failed. Those releases also refuse it once all of your servers have had the `skills.store` setting at the same time, and removing the setting later doesn't change that. When the old release refuses the database, the rollback method is to restore a backup.